**Could someone just paste a curl command that sets an org member's role to plain `user`?**

This command calls the Claude API's beta Update User endpoint, `POST /v1/organizations/users/{user_id}`:

```bash
curl https://api.anthropic.com/v1/organizations/users/$USER_ID \
    -H 'Content-Type: application/json' \
    -H 'anthropic-version: 2026-10-21' \
    -H "Authorization: Bearer $ANTHROPIC_API_KEY" \
    -d '{
          "role": "user"
        }'
```

Set `USER_ID` to the member's User ID and `ANTHROPIC_API_KEY` to your key before running it. The JSON body carries the new role, and the `anthropic-version` header is optional. The value `user` is accepted by Console and API organizations as well as by Claude Enterprise organizations; the other role values depend on your organization type.